**Q: Customer clicks the help button, no PIN shows. Zoom Cobrowse. What do I check?**

Check that the `pincode_updated` event handler is properly attached. That is the solution the partner-built Zoom plugin's co-browsing guide (GitHub repository anthropics/knowledge-work-plugins) gives for the common issue it lists as "Customer can't see PIN".

The PIN is how the agent reaches the customer in the guide's form assistance scenario for the Zoom Cobrowse SDK. The customer clicks "Get Help", a PIN is generated and displayed, the customer shares it with support, and the agent enters it to see the customer's form.